**One type for everything a TypeScript Agent SDK query yields**

Looping over `query()` from `@anthropic-ai/claude-agent-sdk` delivers many kinds of messages. Assistant replies arrive as `SDKAssistantMessage`, user input as `SDKUserMessage`, and further kinds include `SDKResultMessage`, `SDKSystemMessage`, `SDKPartialAssistantMessage` and `SDKCompactBoundaryMessage`. Hooks have `SDKHookStartedMessage`, `SDKHookProgressMessage` and `SDKHookResponseMessage`. Tasks have `SDKTaskStartedMessage`, `SDKTaskProgressMessage`, `SDKTaskUpdatedMessage` and `SDKTaskNotificationMessage`. `SDKRateLimitEvent`, `SDKAPIRetryMessage` and `SDKPermissionDeniedMessage` are among the remaining kinds. The TypeScript Agent SDK gathers all of them into a single union named `SDKMessage`.

```typescript
for await (const message of query({ prompt: "Hello" })) {
  if (message.type === "assistant") {
    console.log(message.message.content); // SDKAssistantMessage
  }
}
```